**Credential and EDGAR identity in the Research Desk workshop**

The API credential and the EDGAR identity (`ANTHROPIC_API_KEY` and `EDGAR_IDENTITY`) are read from the server's environment in Anthropic's Research Desk workshop for Claude Managed Agents. If the **Setup** tab shows either as missing, they must be set in `.env.local` and `npm run dev` restarted. The EDGAR identity is the contact email sent with automated requests for SEC filings. An analyst session that fails immediately usually has an EDGAR identity problem, because the SEC rejects anonymous requests, or a networking problem. The session's first error event in the Console reveals the cause.